Investors making decisions across public and private markets should get better answers from Claude and not just faster ones, a partner statement on Anthropic's Claude for financial services page argues. The statement credits this to decades of intelligence that is independent and backed by analysts. The two names that supply it to Claude are Morningstar and PitchBook.